A page served over `http://`, carrying mixed content, or blocked by an iframe permissions policy counts as an insecure context, and ruling that out is part of diagnosing a Zoom Probe SDK permission request that errors or a diagnostic that gets no stream. A secure HTTPS context should be in use. Two further conditions need confirming: browser-level camera/mic permissions are granted, and another application is not holding the device. This checklist comes from "Probe SDK Common Issues", the guide bundled with the partner-built Zoom plugin for Claude.